The cold-start interview of the corporate-legal plugin (Anthropic's claude-for-legal repository) can be paused by saying "pause," "stop" or "let me come back to this." Its skill then has Claude write a partial configuration to `~/.claude/plugins/config/claude-for-legal/corporate-legal/CLAUDE.md` with this comment at the top:

```
<!-- SETUP PAUSED AT: [section name] — run /corporate-legal:cold-start-interview to resume -->
```

Unanswered fields receive `[PENDING]` markers, which are distinct from `[PLACEHOLDER]` markers.